Account, site, user and common area are the four levels at which Zoom Phone outbound calling endpoints operate, and the resource name inside a granular OAuth scope shows which level is meant. Three levels put a prefix on the name: `site_outbound_calling_rule`, `user_outbound_calling_rule` and `common_area_outbound_calling_rule`. The account level has no level prefix and is the only one with two names, `list_outbound_calling_rules` for reads and `outbound_calling_rule` otherwise. This naming appears in the Outbound Calling table of `granular-scopes.md`, in the Zoom plugin for Claude in anthropics/knowledge-work-plugins.